**`io.modelcontextprotocol/clientCapabilities`**

In Model Context Protocol (MCP) version `2026-07-28` and later, `io.modelcontextprotocol/clientCapabilities` is a key in a request's `params._meta` object. Its `extensions` field carries the extensions that the client supports, and the client includes it within each request. This `tools/call` request advertises the UI extension:

```json
{
  "jsonrpc": "2.0",
  "id": 1,
  "method": "tools/call",
  "params": {
    "name": "get_weather",
    "arguments": {
      "location": "New York"
    },
    "_meta": {
      "io.modelcontextprotocol/protocolVersion": "2026-07-28",
      "io.modelcontextprotocol/clientCapabilities": {
        "extensions": {
          "io.modelcontextprotocol/ui": {
            "mimeTypes": ["text/html;profile=mcp-app"]
          }
        }
      },
      "io.modelcontextprotocol/clientInfo": {
        "name": "ExampleClient",
        "version": "1.0.0"
      }
    }
  }
}
```